**The `match` block for EKS workloads**

`match` is the part of a Claude API Workload Identity Federation (WIF) rule that checks the claims of an incoming token. For an Amazon EKS pod it tests the Kubernetes `sub` claim and the Anthropic audience:

```json
"match": {
  "subject_prefix": "system:serviceaccount:inference:inference-worker",
  "audience": "https://api.anthropic.com"
}
```

The pod has to project a dedicated service-account token carrying that audience. The default token from IAM roles for service accounts (IRSA) has the audience `sts.amazonaws.com` and should not be reused for this exchange.